**Moving to `auto` and strict tools for Claude Sonnet 5.6**

Suppose a Messages API application on Claude Haiku 4.5 obliges the model to call a tool in each request. After a switch to Claude Sonnet 5.6, those requests fail with errors, and the fix is to use `auto` together with strict tools. The same change is needed from Claude Haiku 5.5, Sonnet 4, Sonnet 4.5, Sonnet 4.6, and Sonnet 5, while migrations from Claude Sonnet 5.5 have no such step. The pattern being retired is called forced tool use.